# Troubleshooting: applying to the Cyber Verification Program with a cloud account

These entries cover the cloud account route into Anthropic's Cyber Verification Program (CVP), the program for verified security professionals. Applications go through Anthropic's Verification Portal.

**You created a free Anthropic account but can't apply.** The account needs no billing information, but applying isn't possible until you either link a cloud account or buy Claude Console credits.

**You aren't sure your platform qualifies.** The route covers Claude Platform on AWS, Claude Platform on Google Cloud, Google Cloud Agent Platform, and Microsoft Foundry. Amazon Bedrock is covered only if you have a data retention exemption that covers CVP.

**The portal asks you to run a CLI command.** This prompt is expected. The command links your cloud service provider account and verifies that you are an admin.

**You have a dozen AWS accounts to link.** The portal allows up to 10 GCP projects or AWS accounts.

**You use both Claude Platform on AWS and Bedrock.** Link Claude Platform on AWS first and Bedrock afterward. For AWS, enter the 12-digit account ID and create the verification role with the launch link or command that the portal provides.

**You are linking Azure and have no Claude model deployed.** Deploy a Claude model in Microsoft Foundry before you run the commands shown in the portal. Azure also takes two identifiers, so have both the subscription ID and the directory (tenant) ID ready.